Two Zoom app types cover four authorization use cases, split three to one. A General app serves User Authorization, Device Authorization and Client Authorization, and a Server-to-Server app serves Account Authorization. A developer choosing an app type can therefore start from the use case. The mapping appears in the table "Four Authorization Use Cases" in `zoom-oauth`, the reference skill for authentication in the Zoom plugin for Claude.